**How to read an environment's visibility scope with the Anthropic Terraform provider**

The `anthropic_beta_environment` data source reads an Environment resource, whether it is a cloud environment or a self-hosted one. It belongs to the Anthropic Terraform provider, which is public beta software. These steps expose an environment's `scope`.

First, declare the provider with its only official address, `anthropics/anthropic`, and run `terraform init` to install it from the Terraform Registry. A provider runs with access to your Anthropic credentials, and one installed from any other address could read them.

Second, add the data block and set `environment_id`, the single required argument, which is a String.

```hcl
terraform {
  required_providers {
    anthropic = {
      source = "anthropics/anthropic"
    }
  }
}

variable "environment_id" {
  type = string
}

data "anthropic_beta_environment" "current" {
  environment_id = var.environment_id
}

output "visibility" {
  value = data.anthropic_beta_environment.current.scope
}
```

Third, decide whether to set `betas`, the only optional argument. It is a List of String whose values go into the `anthropic-beta` header. They are additions: `managed-agents-2026-04-01` is always sent, and the provider's own `betas` are sent too, so neither needs to be repeated here. Apart from `environment_id` and `betas`, nothing in the data source can be set, because the remaining attributes are read-only.

Finally, interpret the output. The `scope` attribute is the environment's visibility scope and has two available values. The value "organization" means that all accounts can see the environment, and "account" means that only the owning account can.